**Predicting the exact size Claude will process**

Scaling the longest side to the edge limit by hand often gives the wrong answer, because Claude also caps visual tokens, counted as `ceil(w / 28) * ceil(h / 28)`. The true pre-padding size is the biggest one that keeps the aspect ratio, keeps both rounded-up sides within the edge limit and stays inside the token budget. Images already within limits keep their dimensions. A binary search over the long edge finds the rest, as in Anthropic's Python reference function `resized_size` (standard-tier defaults; use 2576 and 4784 for high-resolution-tier models).

```python
import math

def count_image_tokens(width, height):
    return math.ceil(width / 28) * math.ceil(height / 28)

def resized_size(width, height, max_edge=1568, max_tokens=1568):
    def fits(w, h):
        return (
            math.ceil(w / 28) * 28 <= max_edge
            and math.ceil(h / 28) * 28 <= max_edge
            and count_image_tokens(w, h) <= max_tokens
        )

    if fits(width, height):
        return (width, height)
    if height > width:
        resized_h, resized_w = resized_size(height, width, max_edge, max_tokens)
        return (resized_w, resized_h)
    aspect_ratio = width / height
    lo, hi = 1, width  # lo always fits; hi never fits
    while lo + 1 < hi:
        mid = (lo + hi) // 2
        if fits(mid, max(round(mid / aspect_ratio), 1)):
            lo = mid
        else:
            hi = mid
    return (lo, max(round(lo / aspect_ratio), 1))
```